Flaws that a change takes no part in fall outside a review of that change, and the Claude Security plugin's report leaves them to a codebase scan. Candidates the panel found real but older than the change are still listed, from `coverage.preExisting`. The researcher effort in `coverage.researchEffort` is reported as requested rather than measured, because the model's runtime may apply its own. The plugin's report spec sets these rules for a changes or commit scan, where the report says the change, not the repository, was reviewed.